**Q: If I run the digest in Anthropic's Enterprise Search plugin and don't pass a flag, how far back does it look?**

It covers the last 24 hours. The digest skill, part of the Enterprise Search plugin in Anthropic's GitHub repository anthropics/knowledge-work-plugins, summarizes recent activity across your connected tools, and it tells Claude to default to `--daily` when you give no time-window flag. To cover a different period, say so explicitly. The skill's argument hint lists the options:

```
[--daily | --weekly | --since <date>]
```

`--weekly` covers the last 7 days, and `--since` takes a custom starting point such as `--since yesterday`, `--since Monday` or `--since 2025-01-20`.